SDK helpers for Claude structured outputs can, in most cases, transform a schema that uses unsupported constraints. That matters because the Claude API accepts standard JSON Schema only with limitations, and an unsupported feature that reaches it, such as the numerical constraint `minimum`, comes back as a 400 error with details. The ability exists in most helpers, not in every one. Some schema rules and limits are different on Claude 5.5 and earlier models.